Before leaving a long refactoring job running in a disposable container, Tomasz exported a variable meant to stop Claude Code from pausing on risky deletes. At startup he noticed a line with the words `has no effect in this session` and hoped it would sort itself out later.

It won't. That notice, and its variant `has no effect on dangerous rm commands in this session`, tells him that `CLAUDE_CODE_EVEN_MORE_DANGEROUSLY_SKIP_PERMISSIONS` will not change anything for the entire session. Bash `rm` and `rmdir` commands on critical paths, such as the working directory, get the same prompt or denial they normally would.

Tomasz needs to find the cause, such as a `PermissionRequest` hook or a deny rule on Bash, remove it and restart `claude`. The variable requires Claude Code v2.1.311 or later and `bypassPermissions` mode, and it is meant only for isolated environments he can afford to lose.